The narrowest-scope rule in Claude Tag settles which credential Claude uses when bundles overlap. A bundle is a set of access that applies at one of three scopes: **Slack** (every connected workspace and channel), a workspace, or a single channel. Because bundles inherit downward, more than one credential can cover the same request. Claude then uses the credential from the narrowest scope, so a channel's credential is chosen over a workspace's, and a workspace's over one from **Slack**.